**Questions and Answers on Enterprise Frontier Safeguards**

*What is Enterprise Frontier Safeguards?*
Enterprise Frontier Safeguards (EFS) is an Anthropic offering that provides detection of sophisticated misuse and remains compatible with zero data retention (ZDR), under which enterprises' data is retained by neither Anthropic nor any cloud provider. Anthropic announced its public beta on November 23, 2026.

*Who can get it, and where?*
Eligible enterprise customers can use the beta, for their organization's internal use only. It runs on four platforms: Amazon Bedrock, Claude on Google Cloud, the Claude Platform and Claude Platform on AWS. At the time of the announcement, Microsoft Foundry support was described as coming soon. EFS is unavailable to organizations that have HIPAA readiness turned on.

*Does Anthropic train on the data that EFS analyzes?*
Anthropic says it does not. Once EFS is live with the customer's own bucket, inputs and outputs are used only for automated safety monitoring, the layer that looks for patterns of misuse across many requests. They are never used for model training or classifier training.

*Is everything on the Claude Platform covered?*
No. EFS covers requests to the Messages API. It doesn't cover data stored by other features, with code execution containers and Files API uploads as examples.

*Can EFS be used with batch processing or managed agents?*
On the Claude Platform, neither the Batch API nor Claude Managed Agents is supported.